`close_tab` and `switch_tab` each require a `tab_id` input from Claude, and the Claude API renders that value into the result text. For that reason the input follows the limits that apply to `tab_id` in the `browser_state` tab report of the browser use tool (`browser_toolset_20260801`): non-empty, at most 4,096 characters, and free of control characters (including newlines) and Unicode line or paragraph separators. When a call's `tab_id` violates them, answer with an error result instead of a `browser_state` block.